# Reviewer's Checklist for an Initiating-Coverage Draft

Use these questions to test a draft against Task 5 (Report Assembly) of the initiating-coverage skill, from the equity-research plugin in Anthropic's anthropics/financial-services repository.

**Whole document**
- Is the DOCX file 30-50 pages long, and no shorter than 30?
- Does it contain 10,000-15,000 words, and no fewer than 10,000?
- Are 25-35 PNG or JPG charts embedded, along with 12-20 financial tables?
- Is page coverage between 60% and 80%?

**Page 1, the Investment Summary**
- Does the rating box give one of BUY, OUTPERFORM, HOLD, UNDERPERFORM or SELL?
- Does it also show current price, target price, 52-week range, market cap and enterprise value?
- Are there 3-4 bullets, each with the ■ character, a bold topic header and 3-5 sentences, leading with key numbers?
- Does the summary table span 2-3 historical and 2-3 projected years, labelled "A" for actual and "E" for estimate?

**Risk Assessment**
- Does it run 600-900 words and describe 8-12 risks in 50-100 words apiece?
- Are the risks grouped as company-specific (4-6), industry/market (3-4), financial (2-3) and macroeconomic (2-3)?

**"Company 101," the company background**
- Are all eight parts present: Company Description, Company History, Management Team, Products & Services, Customers & Go-to-Market, Industry Overview, Competitive Landscape and TAM (total addressable market) Analysis?
- Do 3-4 key executives each have a 300-400 word bio, and is governance structure covered?
- Are 5-10 key competitors discussed?